**Q: I launched Claude Code with `--dangerously-skip-permissions`, typed `/resume` to switch to an older conversation, and landed in plan mode. I thought my launch flag overrode everything?**

Not for `/resume`. With or without an argument, `/resume` normally continues the conversation you switch to in your current session's permission mode. A conversation that ended in plan mode is the exception: it resumes in plan mode even if you launched with `--permission-mode` or `--dangerously-skip-permissions`.

That exception has its own limit. If the conversation was already open earlier in this same run of Claude Code, such as the one you started in or one you left with `/clear` or `/resume`, it takes your current permission mode instead. A deny rule removing `ExitPlanMode` or the `permissions.denyInsteadOfPrompting` setting can also keep plan mode from returning.